The team behind a hiking trip planner wants Claude to check conditions at a trailhead before suggesting a route. Their backend function is simply called `weather`, and they are about to reuse that label when exposing the function through the Claude API. The word could mean today's conditions, a forecast or past records.

In Claude API tool use, every tool definition requires a name, a description and a JSON Schema for its inputs, and the name should be specific. `get_current_weather` is a better name than `weather`: it states the action and which weather is meant. Names such as `search_database` and `send_email` are clear and descriptive in the same way.

```json
{
  "name": "get_current_weather",
  "description": "Get current weather for a location",
  "input_schema": {
    "type": "object",
    "properties": {
      "location": {
        "type": "string",
        "description": "City and state, e.g., San Francisco, CA"
      }
    },
    "required": ["location"]
  }
}
```